A disabled or budgeted `thinking` configuration is rejected with a 400 error by some current Claude models. `thinking` is the Claude API request setting that configures the model's reasoning, and support for its options varies from model to model. Any proposed change to it must therefore be checked against the specific target model before it ships. When the aim is simply shorter reasoning, the control to use is the effort parameter, `output_config.effort`, on models that expose it.